# Worked example: moving deployments to a new agent with the Anthropic Terraform provider

A team has an agent labelled `triage_old` in its Terraform configuration, with two deployments that refer to it through their `agent` argument. It wants both deployments to use a new agent, `triage_new`.

The tempting edit adds `triage_new`, repoints the deployments and deletes `triage_old` in one apply. That edit loses the deployments. When an agent is destroyed or replaced, all of its deployments are archived for good, and nothing in the plan reveals this. The repointing doesn't help, because by default Terraform destroys the old agent first.

Splitting the work into two applies keeps the deployments.

**First apply**

1. Write a resource block for `triage_new`.
2. Change the `agent` argument of both deployments to refer to it. One deployment also sets `version` in that argument, so the team updates that value too.
3. Set `deletion_protection = false` on `triage_old`.
4. Run `terraform apply`.

**Second apply, only after the first succeeds**

1. Delete the resource block for `triage_old`.
2. Run `terraform apply` again.

Step 3 follows the provider's general rule for deletion protection, the setting that guards a resource against being destroyed or replaced. Protection comes off in an earlier apply than the one that destroys or replaces the resource. In the ordinary case, you set `deletion_protection = false`, apply that change alone, and then carry out the destroy or replacement. Where a resource was replaced, you finish by setting `deletion_protection = true` and applying once more.